**Claap: structured sales context for Claude**

Claap appears in the Claude marketplace as a plugin for sales work. It brings a team's sales context into Claude, and Claap's listing promises that a user can ask about any deal, call or objection and receive a sourced answer in seconds.

The plugin builds on work that Claap does with sales data. Claap records calls, syncs emails and labels every customer signal into what it calls structured AI fields. Its listing contrasts this with other integrations: "Most connectors hand Claude raw transcripts to wade through. Claap hands it answers." The stated effect is that Claude reasons over the full sales context instead of a slice of it.

A simple request shows the approach. Claap's own example prompt is "Summarise yesterday's demo with Contoso and list the next steps." To answer a question like this about what happened on a call, Claude reads Claap's AI summary of the call and does not go through the whole transcript.

Claap ties the quality of the answers to this design. Because they are read from its structured fields rather than inferred from raw recordings, the listing says, answers come back sourced and consistent and are not re-derived on every run. That claim about consistency, like the claim about speed, is Claap's own description of its product.